**Q: My MCP channel server now speaks protocol revision 2026-07-28, and Claude Code no longer treats it as a channel. Bug?**

This is expected behavior. A channel is an MCP server that pushes messages into your Claude Code session. On Claude Code's v2 MCP runtime, outside compatibility mode, a channel server that negotiates revision 2026-07-28 can't deliver channel messages, so Claude Code doesn't register it as a channel.

To keep the server on the earlier handshake, set the `MCP_PROTOCOL_NEGOTIATION` environment variable to `legacy`:

```bash
MCP_PROTOCOL_NEGOTIATION=legacy claude
```

The setting isn't limited to the channel server. With `legacy` in place, Claude Code also stops asking all of your other MCP servers about revision 2026-07-28.